**When a call's reported cost includes earlier calls**

A Claude Agent SDK result can show a `total_cost_usd` estimate that covers more than the work of the `query()` call that produced it. This happens when the call continues earlier ones, because the spend from those earlier calls is counted in the figure too. Calls made independently behave differently: each reports its own cost and nothing else. The continuation comes from passing a session ID through the `resume` option, and the chain of calls linked that way is called a session.